**Q: Which strings catch the non-API-key credentials when auditing Managed Agents `limited` sandboxes? Or can I ignore those?**

Don't ignore them. On Claude Managed Agents (beta), Claude API access tokens and other Claude credentials can fail on the restricted calls from a `limited` sandbox too, so they belong in the migration alongside API keys.

Access tokens show up under `ANTHROPIC_AUTH_TOKEN`, `ANTHROPIC_PROFILE` and `fdrl_`. Credentials for a self-hosted worker show up under `ANTHROPIC_ENVIRONMENT_KEY` and `ANTHROPIC_WORK_SECRET`. In a checked-out repository, one command covers all five:

```bash
grep -rnE 'ANTHROPIC_AUTH_TOKEN|ANTHROPIC_PROFILE|fdrl_|ANTHROPIC_ENVIRONMENT_KEY|ANTHROPIC_WORK_SECRET' .
```

Run the same search over the other files, agent prompts and deployments that your sessions use.